An internal knowledge-base bot uses a stored Notion API key. Over a few months the maintainer needs to swap in a new key, fix a misleading label, and start sending the key in the request body. His script deletes and recreates the stored entry for each change.

None of these three changes needs a new entry. In Claude Managed Agents (beta), the key is a credential inside a vault, the per-user store of third-party secrets. An existing credential can be updated in these fields:

- The secret values, which covers the new key.
- `display_name`, which covers the label.
- `injection_location`, on environment variable credentials only. It controls whether the secret is substituted into request headers, the request body, or both.

In Python the method is `client.beta.vaults.credentials.update`. Structural fields such as `secret_name` and `mcp_server_url` are locked after creation and cannot be changed this way.